**Q: Here's what puzzles me about Anthropic's Enterprise Frontier Safeguards. How can Anthropic spot patterns across many requests if it isn't storing any of them?**

The data stays on the customer's side, and the analysis goes to it. Pattern detection comes from automated safety monitoring, Anthropic's second defensive layer. The first layer is Claude's classifiers, which screen individual requests in real time, while automated safety monitoring looks for patterns of misuse across many requests. Through Enterprise Frontier Safeguards (EFS), Anthropic provides that second layer without storing any customer data. The monitoring system analyzes data that is stored entirely on infrastructure the customer controls.